**Lots of towns share a name. I assume the Tripadvisor plugin tells Claude to ask me which one I mean before it searches. True?**

That is what the listing calls for. The Tripadvisor plugin's page in the Claude marketplace says, "The model must handle edge cases like ambiguous location names (e.g., "Springfield") by seeking clarification before executing a search." The order matters in that instruction: the clarifying question comes first and the hotel search comes after it. So if you ask for hotels in Springfield without saying which one, the listing directs the model to check with you before running the search. The plugin's tools operate on specific Tripadvisor location or hotel IDs.